# Weak and Strong Metadata in Agent Skills, Side by Side

Vagueness can creep into both metadata fields at the top of an Agent Skill's `SKILL.md`: the `name` and the `description`. The comparisons below set weak wording against stronger wording.

## Descriptions

A description should say what the Skill does and when Claude should use it, with specific triggers and key terms.

| Too vague | Effective example from Anthropic |
|---|---|
| `Processes data` | `Analyze Excel spreadsheets, create pivot tables, generate charts. Use when analyzing Excel files, spreadsheets, tabular data, or .xlsx files.` |
| `Helps with documents` | `Extract text and tables from PDF files, fill forms, merge documents. Use when working with PDF files or when the user mentions PDFs, forms, or document extraction.` |
| `Does stuff with files` | `Generate descriptive commit messages by analyzing git diffs. Use when the user asks for help writing commit messages or reviewing staged changes.` |

The right-hand entries trigger on different things. The Excel one lists data types down to a file extension, the PDF one includes topics that the user mentions, and the Git Commit Helper one responds to what the user asks for.

## Names

Avoid vague names such as `helper`, `utils` and `tools`, and overly generic ones such as `documents`, `data` and `files`. Names like `analyzing-spreadsheets` and `processing-pdfs` state an activity.

## Collections

A set containing `processing-pdfs`, `spreadsheet-analysis` and `process-pdfs` mixes three patterns, which should be avoided within one collection. Choosing one pattern makes Skills easier to cite in documentation and conversations, easier to understand from the name, and easier to organize and search. It also keeps the library cohesive and professional.